**Q: We route model calls through our own gateway. Will the built-in web tools work in self-hosted Claude Managed Agents?**

It depends on the gateway's `format` setting. After you turn on web tools, a `gateway` provider in the `anthropic-messages` format supports both `web_search` and `web_fetch`. In any other format, agents get neither.

For comparison, `anthropic` and `foundry` also support both tools, `vertex` supports `web_search` only, and `bedrock` supports neither.

An unsupported combination raises no error. The agent simply runs without the tool, and its definition continues to list it, so don't treat the definition as proof that the tool is active. A custom tool or an MCP server can supply web access in those setups.